A bike-share operator's PHP admin page shows a "settings edited" badge whenever the last-changed time on a city team's Slack channel is newer than yesterday's. Sometimes a manager opens the badge and finds every Claude setting just as it was.

The field is `updated_at` on a channel object in the Claude Tag API, a beta for Claude Enterprise organizations only. PHP and Java spell it `updatedAt`; C# and Go spell it `UpdatedAt`. It moves when a setting changes through the API, in claude.ai, or in Slack. It can also move for a change that no response shows, which explains the empty badges.

A later value is a reason to read the channel again, not proof that a setting changed. The page should call Get Slack Channel with the `slch_` ID, compare the settings with its saved copy, and show the badge only when a value differs.